**Can I put `cache_control` on Claude's thinking blocks?**

*My tool-using agent passes long reasoning back on every call. I'd like that reasoning cached, so I planned to mark each thinking block. Will that work?*

Marking them directly isn't possible. On the Claude API, thinking blocks, which hold Claude's reasoning in an assistant turn, cannot carry an explicit `cache_control` marker. That doesn't exclude them from prompt caching, though. They get cached as part of the request content when you make subsequent API calls with tool results.

Your setup is the common case: during tool use, you send the earlier thinking blocks back along with the tool result to continue the conversation, and they are cached alongside the surrounding content. This caching behavior occurs even without explicit `cache_control` markers.